A drone-photography marketplace moved its infrastructure commands into a new pipeline, and someone filled in the variables afresh. Terraform now halts on the bucket built for Anthropic with "Instance cannot be destroyed."

The file creates a Google Cloud Storage bucket for customer-owned storage in Enterprise Frontier Safeguards (beta) on Claude Platform. For this message, and for "organization_id differs from the value that Terraform's state keeps", the fix is to pass the values of the first apply, for example:

```bash
terraform apply \
  -var "project_id=acme-claude-storage" \
  -var "project_number=123456789012" \
  -var "organization_id=8a3f2c1e-5b7d-4e9a-a1c6-2f4e8d0b7c35" \
  -var "bucket_name=acme-claude-retention" \
  -var "region=us-east5"
```

One exception applies. If the first apply itself used the wrong `organization_id`, the team should change nothing and contact its Anthropic account team. Removing `prevent_destroy` from the file is never the way past the message: altering what the file created can lose data or end Anthropic's access.